A podcast fact-checking agent on the Claude API piles up search results over a three-hour episode. Its developer plans to have old results dropped on the server but cannot tell how large the prompt will then be, because the application's own copy of the history is never trimmed.

The token counting endpoint answers this. It supports context management, so it can preview a prompt after context editing, the beta feature (header `context-management-2025-06-27`) that clears selected content before the prompt reaches Claude. The developer sends it the conversation along with the same `context_management` edits that the real request would carry. A response looks like this:

```json
{
  "input_tokens": 25000,
  "context_management": {
    "original_input_tokens": 70000
  }
}
```

The top-level `input_tokens` is the size once the edits are applied. The nested `original_input_tokens` is the size before anything was cleared.